While debugging a data pipeline, a developer finds tool output in the team's telemetry backend. She searches the saved request and response bodies for the same text, finds nothing, and suspects a broken export. Her Claude Code session ran in Code Mode, where this gap can occur.

`OTEL_LOG_RAW_API_BODIES` makes Claude Code log raw Anthropic Messages API bodies, which can include the system prompt, earlier turns and tool results. In Code Mode, however, code can read output without returning it to Claude, and the bodies can lack that output. If `OTEL_LOG_TOOL_CONTENT` (tool content in trace spans) or `OTEL_LOG_TOOL_DETAILS` (tool input arguments) is set, the OpenTelemetry backend can still receive it. The bodies are therefore not a guaranteed complete record of what those two variables export, and she should review the variables separately from the bodies.